An engineer who follows a security finding to the wrong line starts doubting everything else in the report while trying to track the bug down. By that reasoning, a mislocated finding does more harm than one the scan missed altogether. For this reason, each finding written into CLAUDE-SECURITY-RESULTS.md has to name a genuine `file:line` location, a requirement stated in `report-spec.md` from the Claude Security plugin for Claude Code.